Even with a third-party provider configured, Claude Code's WebFetch domain safety check still contacts `api.anthropic.com` by default, and setting `skipWebFetchPreflight: true` is the exception that stops it. So that domain should stay allowed next to the provider's own endpoint. OAuth sign-in and token refresh depend on two more domains, `claude.ai` and `platform.claude.com`. All of these have to be allowed explicitly when Claude Code runs through the sandbox runtime, `@anthropic-ai/sandbox-runtime`, a beta research preview that blocks the network by default.